The reach of Claude Opus 4.8's default house style covers two kinds of output: web UIs and slide decks. That style means warm cream backgrounds, serif display type, italic word-accents and a terracotta or amber accent. It reads well for three kinds of brief, which are editorial, hospitality and portfolio work. A presentation request can therefore come back in the same look as a web page request, and whether the look suits the job depends on the brief. Dashboards, dev tools, fintech, healthcare and enterprise apps are a poor fit for it.